**Q: Wouldn't it be simplest to write "always use a workflow run" in my Managed Agents system prompt so the behavior is consistent?**

Never write that. A dynamic workflow run in Claude Managed Agents (beta) spreads a job across many agents, and every agent in a run uses tokens, so runs should be kept to the tasks that need them.

A good system prompt names two groups of tasks from your agent's domain. One group calls for a run, such as scanning a whole repository or checking many sources. The other is the small work that the agent should do itself. A contract-review agent draws the line like this:

```text
When you're asked to review more than a few contracts, start a workflow run that reads them in parallel and combines the findings. Review one or two contracts yourself, without a run.
```

Swap in the tasks from your own domain.